The `compact_20260112` edit and the `compact-2026-01-12` beta both reappear on follow-up calls after threshold compaction has summarized a Claude Messages API conversation. The summary itself must travel too: passing the returned `compaction` block back is required in order to continue with the shortened prompt. The easiest method is to append the whole `response.content` as an assistant message, as this Python SDK code does with the previous `response`.

```python
messages.append({"role": "assistant", "content": response.content})
messages.append({"role": "user", "content": "Now add error handling"})

response = client.beta.messages.create(
    betas=["compact-2026-01-12"],
    model="claude-opus-5-6",
    max_tokens=16000,
    messages=messages,
    context_management={"edits": [{"type": "compact_20260112"}]},
)
```